**What a gateway does with an unfamiliar key ID from Claude Tag**

A token from Claude Tag's federated agent access may arrive with a `kid` (key ID) that your gateway doesn't recognize. Rejecting it straight away is the wrong order: refetch the key set first, and refuse only afterward. Selection of the verifying key goes by `kid`, and ES256 is the sole algorithm to allow. Those keys come from the JSON Web Key Set (JWKS) that `https://identity.anthropic.com/agents/.well-known/openid-configuration` names.